A wedding-planning app's backend uses a JSON helper that strips every empty value before serializing. When its developer reused the helper to recompute hashes of Anthropic access records, some records stopped matching. The Access Transparency transparency log (beta, on the Claude Platform Compliance API) hashes each event as a leaf, and a leaf has separate rules for missing data depending on the kind of field.

Take a required field such as `workspace_id`. If the Activity Feed event omits it or serves `null`, the leaf still carries the key: `"workspace_id":null`. For an optional field such as `user_profile_id`, omission or `null` means that the leaf has no such key, and an optional field never appears as `null` in a leaf.

The helper also treated `""` as nothing. An empty string is distinct from `null`, so the developer's code has to keep `""` as served.